Priyanka manages engineering tools at a logistics company. One team wants Claude out of its merge decisions, while the other teams are content, and she wonders whether opting out has to affect everyone.

It doesn't. Claude Approvals, the check on GitHub pull requests that reports who still has to approve, can be turned off at three scopes: one repository, a GitHub organization, or the whole Claude organization. Priyanka needs the single-repository scope.

Whichever scope she picks, turning Approvals off is the third of four steps. Before it, she turns on **Dismiss stale pull request approvals when new commits are pushed** where GitHub requires approvals, and removes **Claude Approvals** from the required checks. After it, she dismisses Claude's approving reviews on open pull requests.